**Q: We used Amazon Bedrock with Claude Code before. My AWS credentials are all in place, so I figured it would move to Claude Platform on AWS by itself. Why hasn't it?**

Having AWS credentials in your environment isn't enough, because Claude Platform on AWS is opt-in. You enable it with `CLAUDE_CODE_USE_ANTHROPIC_AWS=1`, alongside `ANTHROPIC_AWS_WORKSPACE_ID` and `AWS_REGION`. Your earlier setup may also be in the way: Amazon Bedrock and Microsoft Foundry take precedence in Claude Code's provider routing. If either of their variables is still set, unset it:

```bash
unset CLAUDE_CODE_USE_BEDROCK
unset CLAUDE_CODE_USE_FOUNDRY
export CLAUDE_CODE_USE_ANTHROPIC_AWS=1
```